A museum's ticketing team keeps all of its trusted signers concatenated in a single text file, which has grown with every new kiosk vendor. A developer linking Claude to the exhibit-booking tools reaches for that file when asked for the signing root.

That file is the wrong shape for an MCP tunnel in Claude Enterprise. When you bring your own certificate authority (CA), the CA file has three constraints:

- It holds one certificate, so a concatenated bundle doesn't qualify.
- That certificate is PEM-encoded.
- Its size is at most 8 kB.

The developer should save the tunnel's root certificate alone in a PEM file and confirm that it is no larger than 8 kB. The size is worth checking by hand, since a successful upload doesn't prove that a CA meets all the requirements.